Before upgrading dependencies in a Node.js project that reaches the Claude API through a proxy, check one package. The Anthropic TypeScript SDK relies on the built-in `fetch`, and under Node.js 22 or Node.js 24 that `fetch` can't be used with the `ProxyAgent` shipped in version 8 of `undici`. Naming the major version in the install command gets a release that provides a working proxy agent, `undici` 7:

```bash
npm install undici@7
```